The ZSky plugin for Claude can, by its marketplace listing's account, export a single image as a matched ad set. The set covers every placement size, and it carries the user's own copy and logo. One source picture supplied by the user becomes the whole group of ads, sized for their placements and matched to one another.